A developer building an assistant for a furniture retailer wants it to crunch spreadsheets, read from a service that already has an MCP server, and look up stock through code in the retailer's backend. She is unsure how much of this she must execute herself.

Claude Managed Agents offers three kinds of tools, distinguished by who runs them. Prebuilt Claude Agent tools (`agent_toolset_20260401`) cover file operations, bash and web search; in a `cloud` environment Anthropic runs them. MCP tools (`mcp_toolset`) expose capabilities of connected MCP servers and are run by Anthropic's orchestration layer. Custom tools are run by her own application, which handles each call and returns the result.

The spreadsheet work maps to the prebuilt toolset, the existing server to `mcp_toolset`, and the stock lookup to a custom tool.